Claude Sheets, Claude Whiteboards and Claude Data are artifact kinds that come with Claude's paid plans: Pro, Max, Ultra, Team and Enterprise. Claude Sheets, in beta, makes spreadsheets. Claude Whiteboards, also in beta, makes shared boards. Claude Data makes dashboards. On Team and Enterprise, an owner of the organization decides which artifact kinds members can use, so availability there depends on that setting.